**Self-check: true or false about current Claude models**

Test each statement about the Claude API's current recommended models, then read the answer.

**1. Sonnet has more current models than Opus.**
False. Opus is the largest family, with six Active aliases: `claude-opus-5-6`, `claude-opus-5-5`, `claude-opus-5`, `claude-opus-4-8`, `claude-opus-4-7` and `claude-opus-4-6`. Sonnet has four: `claude-sonnet-5-6`, `claude-sonnet-5-5`, `claude-sonnet-5` and `claude-sonnet-4-6`.

**2. A Sonnet model has a smaller context window than an Opus model.**
False for the current lineup. All four Sonnet models and all six Opus models take 1M tokens of context and produce up to 128K output tokens.

**3. An organization must be verified before it can call Claude Fable 5.2.**
False. The verification condition is attached to the Mythos family alone. `claude-mythos-5-2`, `claude-mythos-5-1` and `claude-mythos-5` are Active for verified organizations only, while the Fable, Opus, Sonnet and Haiku models are Active without that condition.

**4. Exactly one current model has a dated full ID.**
True. A full ID is an identifier with a date on the end, and the only one is `claude-haiku-4-5-20251001`, which belongs to Claude Haiku 4.5.

**5. That dated ID is the preferred way to name Claude Haiku 4.5.**
False. Aliases, the short undated identifiers, are recommended wherever they are available, so the string to use is `claude-haiku-4-5`.

**6. Claude Sonnet 4.6 is no longer a current model.**
False. `claude-sonnet-4-6` is listed as Active beside the three Sonnet 5-series models.

**7. Live limits can be checked at runtime.**
True. The Models API reports `max_input_tokens` for the context window and `max_tokens` for max output.